**Q: We ran an A/B test and I can't tell if the result means anything. Does SuperMe cover that?**

It does, through its `evaluate-metrics` skill. SuperMe is a plugin in the Claude marketplace, and its listing describes this skill as meant for when the user asks whether a number or test result is good or real. One of the sample questions is nearly yours: "is this A/B result real". The other two examples concern retention, namely "is 40% retention good for B2B" and "what retention should we aim for". The 40% figure is part of an example question and isn't offered as a benchmark. Per the description, the skill applies even when the question is asked casually.